An archivist at a local history society wants Claude to look at a donation form the way a person would, seeing where the labels and blank spaces fall on each page. The pdf skill of the research-agent demo in anthropics/claude-agent-sdk-demos turns the PDF into pictures for that purpose. Its FORMS.md gives this command, run from the directory that holds the file:

```
python scripts/convert_pdf_to_images.py <file.pdf> <output_directory>
```

The script creates one PNG image for each page of the PDF. Both of the skill's workflows use it. When the form has fillable fields, Claude analyzes the images to determine what each field is for. When it has none, Claude examines the images to identify the fields and determine bounding boxes for labels and entry areas.